A crossword publisher, whose organization has a legacy zero data retention (Legacy ZDR) arrangement, lets editors pick among Claude models for drafting clues. The developer wants a helpful notice when a choice is blocked by retention settings, and currently matches on one status code.

One code isn't enough. Some models require 30-day data retention. When the Legacy ZDR arrangement doesn't cover the model being called, the Claude API returns a 400 `invalid_request_error`:

```text
In order to access this model, your organization or workspace must have data retention enabled.
```

Claude Mythos models behave differently: the same situation produces a 404 `not_found_error`. The handler should therefore recognize the 400 by its message and treat a 404 from a Claude Mythos model separately. That 404 can also mean no access to the model, so the notice should mention both possibilities.